The co-owner of a bakery has booked thirty minutes with an employment lawyer to go over a draft reply to an agency charge. He has no legal training and worries that he will spend the time on the wrong questions.

The internal-investigation skill in the employment-legal plugin of Anthropic's claude-for-legal repository addresses this in the brief it gives non-lawyers whose external response has not yet been reviewed by an attorney. One item of the brief lists what to ask: "is this the right theory; are we preserving defenses; should an outside firm take this over; what needs redaction or a privilege log".

These four questions sit beside the risks that the same brief names, which are privilege waiver, inconsistent factual statements and a missed affirmative defense. The skill also warns that waivers of defenses can be inadvertent, and that positions taken in a reply are admissions in later proceedings.